**Sharing saved context across git worktrees in Claude Code**

Someone running Claude Code in several git worktrees of one repository got common project configs and common saved memory among them starting with release 2.1.63 (February 28, 2026). The sharing applied to worktrees of the same repository. The memory in question was the useful context that Claude had started saving on its own in release 2.1.59 (February 26, 2026). That feature is named auto-memory, and it is managed with `/memory`.